**Where a streamed refusal leaves its token, twice over**

A meeting-notes tool streams summaries from claude-sonnet-5-6 to the browser. The developer inspects the opening event of a refused stream for something to pass to a backup model, finds nothing, and concludes that streaming doesn't support it.

It does, later in the stream. With fallback credit (beta) on the Claude API, the two fields `fallback_credit_token` and `fallback_has_prefill_claim` sit in `stop_details` and arrive in the final `message_delta` event. The stream handler has to read through to that event and capture both before deciding how to retry.

The same handler should wrap the retry. A fallback model may refuse as well, and that second refusal can return a new token of its own. Code that parses `stop_details` only on the first attempt would miss it.